Forty product descriptions are missing from a handmade-jewelry storefront. Its developer traces the gap to an afternoon when a teammate had switched off the shop's encryption key. The key is back on, and she is waiting for the descriptions to arrive on their own.

They won't arrive. The storefront's workspace uses a customer-managed encryption key (CMEK), held in the shop's key management service (KMS). While such a key is disabled, Messages API requests in the workspace return a 400 error with the code `cmek_key_disabled`. Re-enabling the key brings back access to the protected data, but requests that failed during the disabled period aren't retried.

She needs to send those forty requests again herself. For next time, her code can save the input of any request that fails with `cmek_key_disabled` and resubmit it once the key has been re-enabled.